**Q: Is there ready-made Node.js code for verifying Zoom Team Chat webhook signatures, and where does it expect the secret?**

A: Yes. The Team Chat webhook guide in the Zoom plugin, a partner-built Claude plugin in anthropics/knowledge-work-plugins, provides `verifyZoomWebhookSignature(req)`, which reads the secret token from the environment variable `ZOOM_VERIFICATION_TOKEN`:

```javascript
const crypto = require('crypto');

function verifyZoomWebhookSignature(req) {
  const signature = req.headers['x-zm-signature'];
  const timestamp = req.headers['x-zm-request-timestamp'];
  const secretToken = process.env.ZOOM_VERIFICATION_TOKEN;

  if (!signature || !timestamp) {
    throw new Error('Missing signature headers');
  }

  const message = `v0:${timestamp}:${JSON.stringify(req.body)}`;

  const expectedSignature = crypto
    .createHmac('sha256', secretToken)
    .update(message)
    .digest('hex');

  if (signature !== `v0=${expectedSignature}`) {
    throw new Error('Invalid webhook signature');
  }

  return true;
}
```

It throws 'Missing signature headers' if either header is absent, throws 'Invalid webhook signature' on a mismatch, and otherwise returns `true`.